The user's role determines the wording at the very top of a matter file in the commercial-legal plugin from anthropics/claude-for-legal. That role is set under `## Who's using this` in the practice-level CLAUDE.md, the plugin's practice profile, while the plugin config's `## Outputs` section supplies the text. What results is the work-product header, the first element of the `matter.md` template that the matter-workspace skill uses for each matter.